A fintech's gateway lists its models under house aliases. After an update, Yuki, the administrator, finds that sessions on those aliases start at a lower effort level than before.

For third-party (3P) deployments, Claude Desktop v20.24353.0 (2027-01-05) changed the default effort to Medium for model names that the app can't match to a Claude model, and gateway aliases are one example. Medium was often lower than the earlier level.

Yuki has two settings to work with, each for a different goal. To start the default model at another level, she sets `defaultModelEffort`. To let users pick a level themselves, she sets `behavesAs` on the alias's entry in `inferenceModels`. Since her data scientists want to choose per job, the second one answers their request.